Ravi's agent migrates records through an old desktop application, and the job takes a few hundred clicks. It runs out of room long before finishing, which surprises him, since the model's capacity sounded generous.

Screenshots are the likely cause. Anthropic's May 2026 article "Best practices for computer and browser use with Claude" notes that every action generates a new image, and each image consumes roughly 1,000–1,800 tokens depending on resolution. The system prompt, tool definitions and text content take space as well. After accounting for those, a 200k context window, the total amount of content the model can hold in a request, can fill up in well under 100 screenshots.

A task of several hundred actions cannot keep every image. Anthropic describes pruning old screenshots, for example keeping only the N most recent ones, and summarizing history when pruning isn't enough.